**`Couldn't back up your Zed keymap` and `Couldn't update your Zed keymap`**

These two messages from Claude Code's `/terminal-setup` in Zed describe different failures. `Couldn't back up your Zed keymap; not modifying it.` means Claude Code couldn't copy `keymap.json` to a `.bak` backup beside it, so it changed nothing. `Couldn't update your Zed keymap, so it was left unchanged.` means the merged result didn't verify as a valid keymap carrying the binding, so Claude Code discarded it instead of writing it. A keybinding block with a duplicated key can cause the second message.